**Keeping oversized spans out of a tracing backend**

Long prompts are bloating the trace storage at a document-processing startup, and Marcus has been trimming them with a script on his collector.

The Claude API can do the trimming before delivery. On a telemetry destination (beta), a registered OpenTelemetry endpoint, `traces.max_content_bytes` is an int32 that sets the most bytes of content one exported span can contain. The API shortens longer content to this size before it delivers the span. A value of `null` means that only the API's maximum applies.

Marcus can include the limit in the body of `POST /v1/organizations/telemetry_destinations`:

```json
"traces": {"max_content_bytes": 8192}
```

Valid values run from 1 up to the API's maximum, and the error for a value above it states the maximum. The limit applies only when `traces.content_mode` is `content`, so Marcus has to set that mode too.